Requests to a Claude Platform workspace may keep succeeding for up to an hour after you cut off its encryption key, and then they fail. That behavior applies once the key has taken effect on the workspace. About an hour is also the window within which Anthropic stops being able to decrypt what a disabled key protects. Both outcomes come from turning off a customer-managed key (CMEK) held in your own key management service.